Customers of Omar's bicycle repair shop often come back a day later to finish a chat about a quote. His current trick is to download yesterday's saved conversation from S3 and paste it at the top of the new prompt.

His assistant runs on the Claude Agent SDK for Python and already mirrors transcripts through a session store, his own copy of the reference `S3SessionStore` adapter. The SDK can resume from that store directly. He passes two options together in `ClaudeAgentOptions`: `session_store`, the store that holds the transcript, and `resume`, the ID of the earlier session.

```python
async for message in query(
    prompt="Continue where we left off",
    options=ClaudeAgentOptions(
        session_store=store,
        resume="previous-session-id",
    ),
):
    ...
```

Here `store` is the `S3SessionStore` instance, and Omar replaces `"previous-session-id"` with the real ID of the customer's earlier session.